Counting `thinking` blocks in captured assistant turns comes before any replay in a Claude API preserved-thinking test, because only replayed reasoning gets checked on models such as Claude Haiku 5.5. The probe script can supply the count at no cost. This invocation validates the capture, prints the plan, including how many thinking blocks will be replayed, and sends nothing:

```text
python3 shared/preserved-thinking-migration/drop_block_probe.py captures/ --dry-run
```

The flag responsible is `--dry-run` on `drop_block_probe.py`.